Turning a sales dataset into a chart with Claude involves moving one file in and another file out. The dataset is uploaded as input for the code execution tool, and the chart that the tool produces is then downloaded. The Files API handles both transfers. The original dataset cannot be pulled back down the same way, because only files created by skills or by the code execution tool are downloadable.